Sam, a solo app developer, ran out of usage on Friday evening with a migration half done. On Saturday he found the work had advanced and part of his new allowance was already spent.

He was using Projects in Claude Code (public beta), where Claude runs each task as a thread. A thread that stops at the plan's limit waits, and by default it continues on its own when the limit resets. That work counts against the next usage window. The behavior is controlled by **Continue threads automatically when usage limits reset** in **Project settings > General**, which is on by default. If Sam needs more usage than his plan includes, he can add usage credits to his subscription.